A company selling a fitness-class scheduling assistant runs it in two places: Claude Platform and Claude Platform on AWS. Its developer is filling in an on-call sheet and needs to know whose inbox gets the warning if someone switches off an encryption key.

The answer differs by platform. When a customer-managed key (CMEK), a key held in the company's own key management service that Anthropic encrypts data with, is revoked or disabled, Anthropic usually emails:

| Platform | Usual recipient |
| --- | --- |
| Claude Platform | Organization members who can manage encryption keys |
| Claude Platform on AWS | The person who completed the organization's setup |
| Claude Models on Google Cloud (Anthropic managed) | The person who completed the organization's setup |

The email is usual, not guaranteed, and no one is told when the key management service is merely unreachable. On Claude Platform, CMEK comes through Enterprise Frontier Safeguards (beta) or Enterprise Data Controls.